After adding an LLM-based check before tool calls, a QA tester named Farah expected Claude Code to stop asking her for approval whenever the check passed. The check passes, yet the permission prompt still appears, and she suspects she has misconfigured something.

Nothing is broken. Her check is a prompt hook (`type: "prompt"`), in which a Claude model evaluates a prompt and answers with JSON such as:

```json
{ "ok": true }
```

When a prompt hook returns `ok: true`, Claude Code handles the action exactly as it would if the hook were not there. A passing result is therefore not a grant of permission, and any permission prompt that would normally appear still applies. What changes the flow is `ok: false`, whose effect depends on the event; on `PreToolUse`, for example, it denies the tool call.